**Checking whether a plugin marketplace is official**

To tell whether a Claude Code plugin marketplace is official, compare its name with fourteen names. Six start with `claude-`: `claude-plugins-official`, `claude-code-marketplace`, `claude-code-plugins`, `claude-for-legal`, `claude-for-financial-services`, and `claude-tag-plugins`. Three start with `anthropic-`: `anthropic-marketplace`, `anthropic-plugins`, and `anthropic-agent-skills`. The remaining five are `agent-skills`, `life-sciences`, `knowledge-work-plugins`, `financial-services-plugins`, and `first-party-plugins`. A match places the marketplace in the official tier; any other name is community or third-party. An official name doesn't remove the need to review a plugin.